**Textbook passage: what happens to advice after the advisor gives it**

When an executor model consults an advisor model through Claude Platform's advisor tool (beta), a second model reads the conversation and writes strategic guidance. Anthropic runs that advisor server-side, which raises the question of where its output goes. The output comes back in the API response, and nothing is stored server-side after the response.

The tool's zero data retention status reads "Eligible (restrictions apply to Covered Models)". The parenthesis matters. Covered Models, a group that includes Claude Opus 5.6, require 30-day data retention unless the organization qualifies to use them with zero data retention. A Covered Model carries that requirement into the advisor role too. Choosing a different executor does not remove it when Claude Opus 5.6 is the model giving the advice, and the request fails if the organization or workspace doesn't meet the requirement. Claude Opus 5.5 is the alternative in that case, since it is not a Covered Model and can advise the same executors.

HIPAA is a separate item with a different answer. The advisor tool is "Not eligible", so `/v1/messages` requests that include the `advisor` tool fall outside HIPAA eligibility. Eligibility for zero data retention does not imply eligibility for HIPAA.

Both statuses are attached to one listed endpoint, `/v1/messages` with the `advisor` tool.

**Check your understanding**

- *Where does the advisor's output end up?* In the API response, with no server-side copy kept afterward.
- *Does a Covered Model escape the 30-day requirement by serving only as advisor?* No. The requirement holds in that role as well, unless the organization qualifies for zero data retention with it.